**Design note: a read-and-update wrapper over beta organization resources (Anthropic Python SDK)**

Our admin tool wraps four beta resources under `client.beta.organization`. They share a pattern: `retrieve` is a GET, `update` is a POST on the same path, and the two methods return the same type. They differ in whether an ID is required, so the wrapper sorts them into two groups.

**Resources addressed without an ID.** Two parts of Claude Code managed settings belong here. `claude_code.managed_settings.configuration` uses /v1/organizations/claude_code/managed_settings/configuration. Its `retrieve()` has no arguments, its `update(**params)` takes only request parameters, and the return type is `BetaClaudeCodeManagedSettingsConfiguration`. `claude_code.managed_settings.rbac_group_default`, the default for RBAC (role-based access control) groups, uses /v1/organizations/claude_code/managed_settings/rbac_group_default. The wrapper must not pass it a group ID, since neither `retrieve()` nor `update(**params)` accepts one. Its type is `BetaClaudeCodeRBACGroupDefaultManagedSettings`.

**Resources addressed by an ID.** A project's tags, at `apps.projects.tags`, are keyed by `claude_project_id` on /v1/organizations/apps/projects/{claude_project_id}/tags and come back as `BetaProjectTags`. A Claude Tag Slack channel, at `claude_tag.slack_channels`, is keyed by `id` on /v1/organizations/claude_tag/slack_channels/{id} and comes back as `BetaClaudeTagSlackChannel`. Its `retrieve(id, **params)` also accepts parameters.

```python
org = client.beta.organization

org.claude_code.managed_settings.configuration.update(**config_params)
org.claude_code.managed_settings.rbac_group_default.update(**default_params)
org.apps.projects.tags.update(claude_project_id, **tag_params)
org.claude_tag.slack_channels.update(channel_id, **channel_params)
```

Channel creation stays outside the wrapper. `slack_channels.create(**params)` posts to /v1/organizations/claude_tag/slack_channels, with no ID in the path, and also returns `BetaClaudeTagSlackChannel`.